A novelist wants Claude's reaction to a rough opening chapter. Before pasting it in, he wonders whether there is a kind of conversation that won't be used for training.

Incognito chats in Claude answer that question directly: they are not used for training. An incognito chat is a temporary conversation that stays out of chat history and out of Claude's memory, and every plan has it (Free, Pro, Max, Ultra, Team, and Enterprise). The novelist opens a new chat outside of a project, clicks the ghost icon in the upper right corner, and pastes his chapter.

Exclusion from training is separate from retention. The chat is still retained for 30 days by default, or longer under an organization's custom data retention setting, available for Enterprise plans.